**A progress number that skips values**

Sofia, a machine learning engineer, shows a fast-rising file count in a pane drawn by her Claude Code mod, a plugin that adds interface. The number jumps over many values. She also wonders whether to write a rate limiter so that her refresh requests don't overwhelm the terminal.

Claude Code already throttles redraws of each render site, meaning each place a mod draws. Her mod can call `$.ui.invalidate` every time its data changes:

```javascript
processed += 1
$.ui.invalidate('ui.render')
```

Calls arriving faster than the limit merge into a single redraw. That redraw runs the `ui.render` hook once, and the hook reads the data as it stands at that moment. The newest value appears and the in-between values never do, which explains the jumps. The same limit caps animations: none can run faster than the site is allowed to redraw.